**How the `ant` CLI stores an interactive sign-in**

The `ant` CLI, Claude Platform's command-line tool, can call the Claude API from your own machine after one command, `ant auth login`. That command starts an OAuth flow in your browser against the Claude Console, and the CLI saves the credentials it receives under `$ANTHROPIC_CONFIG_DIR`, whose default location depends on the operating system.

Every sign-in belongs to a profile, a named record that holds credentials and remembers an organization and a workspace. On disk, a sign-in writes `credentials/<profile>.json`. When the sign-in is the first one for that profile, the CLI creates `configs/<profile>.json` as well.

The first sign-in under a profile also settles where the profile works. The browser asks you to pick a workspace, and members of several Claude Console organizations pick the organization before that. The token that comes back is scoped to the chosen workspace, which means resources outside that workspace are invisible to the CLI. If you already know the workspace ID, pass it and the workspace picker is skipped:

```bash
ant auth login --workspace-id wrkspc_01...
```

A machine with no local browser, such as a remote host, can still complete the flow:

```bash
ant auth login --no-browser
```

The CLI prints the authorize URL instead of opening it, and you paste the code that the flow returns into the terminal.

This style of authentication is meant for local development and scripting on your own machine. CI jobs, servers, containers and other non-interactive workloads should authenticate with Workload Identity Federation.